**Q: Is a 404 on reading an EFS message temporary? Wondering whether to wait it out or look elsewhere.**

In Enterprise Frontier Safeguards (EFS), retrying doesn't fix this 404 error in two cases:

- You use an access token on a message in the organization that carries your customers' traffic.
- The message comes from a workspace that is or was linked to a user profile. No key or access token can read it.

The fallback depends on who holds the bucket. If your platform holds it, look there for the message's Transcript. If your customer holds it, the customer does the review.